Reading settings, environment variables and files, timing, making HTTP requests and writing to the debug log are all done in Claude Code's built-in analytics plugin through the interface it received from the `engine.create` fold. Settings come from `settings.read`; switches and describing variables from `env.get`, by literal name; files from `fs.read`, `fs.list` and `fs.exists`; timing from `clock.after` and `clock.sleep`; requests from `http.fetch`; and debug-log lines go through `ui.log`. These non-session calls on `$` belong to the `telemetry` mod.